**Write tools in Claude's Microsoft 365 connector**

Write tools are the Microsoft 365 connector tools that let Claude change content on behalf of members, for example by sending email or editing files. Their starting state depends on when the organization first added the connector. Team and Enterprise organizations that first added it after November 9, 2026 have write tools on by default. An organization that added the connector earlier may already have some or all of them on, so it should check each tool's setting to see which ones are.